Two requests should always be refused by a handler for the Claude API memory tool, even though both commands otherwise work on directories. One is a `rename` that names the top-level memory directory in `old_path`. The other is a `delete` that names it in `path`. Refusing them matches what Claude is told in the tool description: the memory root, `/memories`, is not something it can rename or delete.